**Q: How exactly does the `build-mcp-app` skill turn the ext-apps module into something I can paste inline in a widget?**

The server code in the skill's widget-templates reference (`mcp-server-dev` plugin, anthropics/claude-plugins-official) gets a `require` from `createRequire(import.meta.url)`, resolves `@modelcontextprotocol/ext-apps/app-with-deps` and reads that file. A regex then rewrites the trailing `export{...}` statement into a `globalThis.ExtApps={...}` object, turning each `local as exported` entry into `exported:local`. The result replaces the `/*__EXT_APPS_BUNDLE__*/` placeholder in the widget HTML.

```typescript
import { readFileSync } from "node:fs";
import { createRequire } from "node:module";

const require = createRequire(import.meta.url);

const bundle = readFileSync(
  require.resolve("@modelcontextprotocol/ext-apps/app-with-deps"), "utf8",
).replace(/export\{([^}]+)\};?\s*$/, (_, body) =>
  "globalThis.ExtApps={" +
  body.split(",").map((p) => {
    const [local, exported] = p.split(" as ").map((s) => s.trim());
    return `${exported ?? local}:${local}`;
  }).join(",") + "};",
);

const pickerHtml = readFileSync("./widgets/picker.html", "utf8")
  .replace("/*__EXT_APPS_BUNDLE__*/", () => bundle);
```